**We're drafting the supported-browsers list for an app built on the Zoom Video SDK for Web. What minimum versions do plain video and audio need?**

The browser compatibility table in the Video SDK web reference of the partner-built Zoom plugin (anthropics/knowledge-work-plugins) gives the same minimums for video and for audio:

| Browser | Video | Audio |
|---|---|---|
| Chrome | 80+ | 80+ |
| Firefox | 75+ | 75+ |
| Safari | 14+ | 14+ |
| Edge | 80+ | 80+ |

These figures apply to video and audio only. The table has separate rows for screen sharing and virtual background, where some entries differ: Safari carries a warning at 15+ for screen sharing and doesn't support virtual background, and Firefox needs 90+ for virtual background.